Elliot builds a desktop tool that embeds Claude Code through the Agent SDK. He wants customers' personal automation off inside his tool while his own callbacks continue. It works on his laptop, but on one corporate customer's machines the switch does nothing.

He sets `disableAllHooks` to `true` in the Agent SDK's `managedSettings` option, which requires Claude Code v2.1.309 or later. On a machine where an administrator deploys managed settings, Claude Code ignores the key there unless the administrator lets an embedding host add policy. Elliot needs that customer's administrator to allow it.

Where the key does take effect, user, project, local, and plugin hooks stop, and so do hooks passed in the SDK's `settings` option. An administrator's managed hooks, hooks from force-enabled plugins, and his SDK hook callbacks keep running. His tool's logic therefore belongs in callbacks rather than in `settings` hooks.